To connect Claude to internal data sources, including a Snowflake data warehouse, the manager of Norway's sovereign wealth fund used custom integrations based on the Model Context Protocol (MCP). They were one part of an organization-wide Claude rollout to 700 employees. Anthropic's financial services guide to building autonomous AI agents describes this integration work at Norwegian Bank Investment Management (NBIM).